The `version` field of a skill reference in Managed Agents on Claude Platform selects which version of a skill the agent definition uses. It is optional, accepts a specific version number or `"latest"`, and defaults to `"latest"`. A Python SDK example:

```python
agent = client.beta.agents.create(
    name="Financial Agent",
    model="claude-opus-5-6",
    system="You are a financial analysis agent.",
    skills=[
        {"type": "custom", "skill_id": "skill_abc123", "version": "latest"},
    ]
)
```

Before replacing `"latest"` with a number, call `GET /v1/skills/{id}/versions` in the Skills API, which shows the versions that the custom skill has.